`app.sendMessage` text that an MCP App sends to Claude should be free of invisible characters, with soft hyphens and zero-width spaces as examples. There is an exception for invisible characters that Claude recognizes as part of an emoji or of a writing system. Persian, Hindi and Thai are examples of such writing systems. Outside that exception, Claude can refuse a message that contains invisible characters.